Review instructions written for pull requests can also shape a review run locally in Claude Code. A root `REVIEW.md` tells Code Review what a team wants flagged, at what severity, and what to skip, and the local `/code-review` command follows that root file too. The version requirement for this behavior is Claude Code v2.1.333 or later.